**Q: New to the buy side here. What's the point of handing work to Claude at an investment firm, and what kind of work are we even talking about?**

Anthropic's guide "The AI investment firm" makes the case in terms of time. The work it has in mind is routine and time-consuming, and it gives two examples: updating models after earnings, and reconciling positions and cash. The guide describes Claude taking the first pass on tasks like these. When that happens, the guide argues, people can put more of their time into the decisions that determine returns and into carrying those decisions out.